**Q: Which pinned message should I read when I join an incident late?**

A: With the claude-tag-oncall plugin for @Claude Tag in Slack, the incident has one live pin, and it changes as the incident moves along. When an investigation starts, Claude's status message is pinned as that live pin and supersedes the init-time pin. The status message is edited in place as steps complete, so it reflects progress on the investigation. If the incident closes with a postmortem that has a pinned post, that post supersedes the status message in turn. The order is therefore the init-time pin, then the investigation status message, then the postmortem's pinned post.